**Anthropic's Consumer Terms of Service: the 2024 update date**

The Consumer Terms of Service are Anthropic's terms for its consumer services, such as Claude Pro. Anthropic revised them in 2024, and the changes took effect on May 1, 2024. A support article in the Claude Help Center summarized the revision at a high level, and Anthropic encouraged users to read the updated Consumer Terms of Service in full.